Kenji leads a platform team, and an agent has proposed changes that look as if they were written against the wrong branch. He wants to confirm which repository and branch the session was given.

List Session Resources (`GET /v1/sessions/{session_id}/resources`), a beta Managed Agents endpoint of the Claude API, reports this. Its example response includes an entry of type `github_repository`:

```json
{
  "id": "sesrsc_011CZkZCKr6eXym1gWMPdQiu",
  "created_at": "2026-03-15T10:00:00Z",
  "mount_path": "/workspace/example-repo",
  "type": "github_repository",
  "updated_at": "2026-03-15T10:00:00Z",
  "url": "https://github.com/example-org/example-repo",
  "checkout": {
    "name": "main",
    "type": "branch"
  }
}
```

The `url` names the repository, and `mount_path` gives the location where it is mounted. The branch appears in the nested `checkout` object, which here has `type` set to `branch` and `name` set to `main`. Kenji compares those values with what he expected.